A platform owner asks how many different plugins add hooks to Claude Code across her department. The logs seem useless at first: row after row shows the plugin name as `"third-party"`.

That placeholder is normal in Claude Code's `claude_code.hook_registered` OpenTelemetry event, which is logged per configured hook at session start. When `hook_source` is `"pluginHook"`, the event adds `plugin.name`, and for plugins outside the official marketplace and the built-in bundle the value is `"third-party"` unless `OTEL_LOG_TOOL_DETAILS=1` is set. She can still get her number. The same events include `plugin_id_hash`, a deterministic hash of the plugin name and marketplace that is sent only to her configured exporter. Counting distinct hash values gives the number of contributing plugins without recording their names. If she later wants the names, setting `OTEL_LOG_TOOL_DETAILS=1` reveals them.